At a law firm on a Claude Enterprise plan, Hana wants any employee to be able to find the Research team by name, while only researchers see who is on it. Group visibility settings are granted one by one, so both wishes fit.

Each setting can go to "Group members," meaning members of that group, or to "Everyone" in the organization; leaving both unchecked keeps it off. Hana selects Everyone for "Discover this group" and Group members for "See group members," and she leaves "Share resources with this group" unchecked. The Visibility column in the groups list shows the current state.

If a paralegal can't find Research right away, that is expected, since new settings can take a few minutes to appear in-app. Admin access is unaffected: Owners, Primary Owners, and custom roles with Identity & Access access always see every group.